**Q: When triaging a merge-queue alert with the On-Call Kit, which recent changes get reviewed, and where does that information come from?**

That is the timeline check, third among the first checks in the fictional example merge-queue reference in Anthropic's anthropics/oncall-kit repository. It asks what changed during the incident window, and it names four kinds of change: pipeline-definition merges, CI-infrastructure deploys, flag ramps, and runner capacity events. The example lists where to look like this:

```
(sources: {{deploys}}, {{flags}}, {{code}})
```

The names in double braces are placeholders for capabilities. The kit's skills never name a specific vendor, and the generated `STACK.md` file maps capabilities to a team's connected tools.